# Decision guide: which Anthropic Java SDK version an agent project needs

A project that uses Managed Agents, sessions or memory stores through the Anthropic Java SDK can set its minimum version by finding the newest release among the features it uses.

| The project needs | Release that added it |
|---|---|
| Session budgets, the advisor tool, a pinned inference location, or skills auto-loading from GitHub | 2.53.0 (2026-08-07) |
| `output_behavior` on dream creation | 2.54.0 (2026-08-13) |
| Managed Agents web search config, or self-hosted sandbox memory | 2.57.0 (2026-08-19) |
| Managed Agents vault refresh tokens up to 8192 characters | 2.61.0 (2026-09-04) |
| Auto mode tool permissions for Managed Agents | 2.62.0 (2026-09-10) |
| Public GitHub repositories mounted in a session with no `authorization_token` | 2.62.0 (2026-09-10) |

**If the project sets budgets,** the amount of a Managed Agents budget is in cents, so "500" means $5.

**If it creates dreams,** a dream takes a memory store as input, and `output_behavior` decides where the result goes. One choice creates a new memory store and the other updates the input store in place.

**If it keeps credentials in a vault,** 2.61.0 brought two changes. It raised the refresh token limit to 8192 characters, and it kept vault credential secrets out of Terraform state through write-only arguments.

**If its sessions mount repositories,** the 2.62.0 support for omitting `authorization_token` covered public GitHub repositories only.

As an example, a project that uses session budgets, configures web search and mounts a public repository without a token needs 2.62.0 or later. Dropping the tokenless mount lowers its minimum to 2.57.0.